The number of Bundles that an audit script collects can be lower than the number that exist in the organization, even with pagination handled correctly. Some of these named sets of access (connectors and repositories, for instance) are run by the product itself, such as one that it creates for a Slack channel. The Claude Tag API, a beta for Claude Enterprise organizations only, omits them from its lists. The omitted group is the Bundles that Claude Tag manages.